# How to replace the key of a vault credential in Claude Managed Agents

A vault is the credential store of Claude Managed Agents. Each credential in it has an identifying key: `mcp_server_url` for MCP credentials and `secret_name` for environment-variable credentials. This procedure covers changing that key, or one of the other fixed fields.

**1. Check whether an update is enough.** Secret values and `display_name` can be updated in place. Environment-variable credentials also accept updates to `injection_location`, the setting that controls whether the secret is substituted into request headers, bodies or both. Rotating a secret therefore needs only an update.

**2. Identify the immutable fields.** Four fields cannot be edited: `mcp_server_url`, `secret_name`, `token_endpoint` and `client_id`. Changing any of them requires a new credential.

**3. Archive the old credential.** Archiving purges the stored secret and frees the key for a replacement. Have the secret value ready from your own records before this step, because vault secrets are write-only and reading a vault returns metadata only.

**4. Create the new credential.** Order matters when the key stays the same. Suppose an MCP credential needs a different `client_id` for the same `mcp_server_url`. The URL must be unique among active credentials in the vault, so creating the replacement while the old credential is still active returns a 409. Archive first, then create.

**5. Exercise it in a session.** The vault stores the credential as provided and does not validate it until session runtime. A successful create says nothing about whether the secret works. A mistake appears during the session as an authentication or downstream error.